A machine-wide npm mirror configuration could interfere with installing `@assistant-ui`, so the project carries an `.npmrc` that pins the public registry. With that in place, `npm install` fetches dependencies and `npm run dev` serves the chat at http://localhost:3000. Two prerequisites come first: Node at version 22 or newer, and Managed Agents access on the Anthropic account being used. These requirements belong to the assistant-ui × Claude Managed Agents quickstart, Anthropic's spreadsheet analyst chat demo in the claude-quickstarts repository.